**Q: If an Artifact download returns HTTP 200, I can mark it as successful, right?**

A `200` isn't enough. The Compliance API's Download Code Artifact Content endpoint (`GET /v1/compliance/apps/code/artifacts/{artifact_id}/content`) streams its body, so an error after the download has started stops the body early with the `200` status already sent. One example is a file stored compressed that is too large once decompressed. A download that runs past a time limit stops the same way, which means that a large ZIP archive can end early, for example on a slow connection.

When the `Content-MD5` header is present, check the body against it. For a single file with no `Content-MD5`, the only sign of trouble is a transfer that aborts before its last chunk. Treat a download that aborts this way as failed.